A paraplanner proofreading a client brief notices two oddities. One system gave a fund's vintage year while the other left it blank, and the two valuations match only because one is rounded.

Neither is a dispute under the alts-brief skill in Anthropic's Claude for Financial Advisors plugin. A field that only one platform returns comes from that platform, and the brief says so, as in "vintage year per Addepar". A platform that answered without the field, or returned it empty, has no figure to set against the other's. For the valuations, the skill covers a NAV (net asset value) that agrees at the same as-of date only because one platform rounds it. It tells Claude to show each as its platform gave it and to use the unrounded one. The paraplanner should therefore see an attribution on the vintage year and both NAVs displayed.